Grant applications drafted by a nonprofit's writing tool occasionally break off in the budget section. The tool calls `claude-opus-5-6` from Python with `max_tokens=1024`, and staff cannot tell a short but complete draft from a truncated one.

The `stop_reason` field of the Claude API response, which says why generation ended, separates the cases. A value of `"end_turn"` means Claude finished its response naturally. A value of `"stop_sequence"` means the output hit a custom stop sequence. A value of `"max_tokens"` means the request's `max_tokens` limit was reached, and the remedy is to increase the limit or use streaming.

```python
if response.stop_reason == "max_tokens":
    print("Draft cut off: raise max_tokens or use streaming")
elif response.stop_reason == "stop_sequence":
    print("Custom stop sequence reached")
elif response.stop_reason == "end_turn":
    print("Draft complete")
```